# Decision Guide: Google Sheets Alone, or Google Sheets with Google Drive?

The Google Sheets plugin in the Claude marketplace gives Claude a connection to Google Sheets so that it can read, analyze, and update a user's spreadsheets. Whether a second connection, Google Drive, is called for depends on how Claude is expected to reach the file.

## The spreadsheet exists and the user links to it

The Google Sheets plugin covers this case. Claude works on spreadsheets that the user links to. The uses that the plugin's listing names can all begin from a linked file: analyzing survey results, keeping trackers and planning sheets up to date, pulling numbers into reports, and asking questions about data in plain language.

## The user wants the spreadsheet found by name

The plugin's listing says to connect Google Drive as well. With both connections in place, spreadsheets can be found by name.

## The spreadsheet does not exist yet

Creating a new spreadsheet is the other task for which the listing directs users to connect Google Drive in addition to Google Sheets.

## Summary table

| Situation | Connections |
|---|---|
| Asking plain-language questions about a linked spreadsheet | Google Sheets |
| Keeping a linked tracker or planning sheet current | Google Sheets |
| Pulling numbers from a linked spreadsheet into a report | Google Sheets |
| Finding a spreadsheet by its name | Google Sheets and Google Drive |
| Creating a new spreadsheet | Google Sheets and Google Drive |

Google Drive is an addition to the Google Sheets connection in these cases, which is why the last two rows list both.